A `DATABASE_URL` entry in Claude Code's `sandbox.credentials.envVars` can mask only the password inside the connection string. The `extract` pattern `://[^:]+:([^@]+)@` captures the password in group 1, and the rest of the URL stays parseable for sandboxed commands. Setting `onExtractNoMatch` to `"deny"` unsets the variable when the pattern matches nothing. Put the entry in user or managed settings, since project and local files drop `mask` entries.

```json
{
  "name": "DATABASE_URL",
  "mode": "mask",
  "extract": "://[^:]+:([^@]+)@",
  "onExtractNoMatch": "deny"
}
```